# First upgrade, nothing yet to lock the backup with

The sole engineer at a wine-list recommendation service is about to upgrade self-hosted Claude Managed Agents for the first time. The backup command expects a file named `cma-backup.agepub`, and he has never created one.

The database dump is encrypted with a backup key, made with the `age` tool, version 1.4.0 or later. Two commands produce the pair:

```bash
age-keygen -o cma-backup.agekey
age-keygen -y cma-backup.agekey > cma-backup.agepub
```

The first line creates the private key, `cma-backup.agekey`. The second writes the public key, `cma-backup.agepub`.

The two files go to different places. Store the private key apart from the backups and don't lose it, because a restore is impossible without it. Keep the public key in the current directory, where the backup command reads it. A team that already has a backup key skips this step.